**Q: My teammate has "Show previews in local notifications" in Claude Code's /config and I don't. Is my install broken? I'd also like to know how to turn previews off.**

A missing row doesn't mean a broken install. Conversation previews in Claude Code's terminal desktop notifications are rolling out gradually, and `/config` lists **Show previews in local notifications** when the rollout reaches you. Check your version too, since the setting requires Claude Code v2.1.348 or later.

To turn previews off, set the key in `~/.claude.json`:

```json
{
  "showNotificationPreviews": false
}
```

Notifications then show a generic message such as `Claude is waiting for your input`. With the default of `true`, they can include the session's name and the start of Claude's reply or question. Claude Code ignores the key in `settings.json`.